Built at a hackathon, a carpool-coordination bot has grown real users, and its creators want any eligible customer to be able to connect and pay for their own usage. Its site still uses the hosting provider's shared address.

That address won't pass when they publish their Linked billing app, a feature of the Claude Platform OAuth beta. Three homepage conditions apply before publishing in the Claude Console. First, a homepage has to be set, either in the checklist's **Prove your domain** step or on the **Appearance** tab. Second, it must sit on a domain of their own; the shared domain of a hosting service doesn't qualify. Third, they need the ability to edit that domain's DNS records, unless their organization has proven the domain already.

They should move the site to their own domain and confirm DNS access, allowing up to 48 hours for DNS changes.